`onCameraControlRequestResult` and `onCameraControlRequestReceived` are the camera control callbacks of `IZoomVideoSDKDelegate`, the C++ event interface of the Zoom Video SDK for Windows. The first carries a user and `bool isApproved`, and the second includes an `IZoomVideoSDKCameraControlRequestHandler*`. Remote control has three callbacks: `onRemoteControlStatus`, `onRemoteControlRequestReceived` with an `IZoomVideoSDKRemoteControlRequestHandler*`, and `onRemoteControlServiceInstallResult` with `bool bSuccess`. The declarations appear in the Windows API reference of the partner-built Zoom plugin in Anthropic's knowledge-work-plugins repository.

```cpp
virtual void onCameraControlRequestResult(IZoomVideoSDKUser* pUser, bool isApproved) = 0;
virtual void onCameraControlRequestReceived(IZoomVideoSDKUser* pUser,
                                           ZoomVideoSDKCameraControlRequestType requestType,
                                           IZoomVideoSDKCameraControlRequestHandler* handler) = 0;
virtual void onRemoteControlStatus(IZoomVideoSDKUser* pUser,
                                  IZoomVideoSDKShareAction* pShareAction,
                                  ZoomVideoSDKRemoteControlStatus status) = 0;
virtual void onRemoteControlRequestReceived(IZoomVideoSDKUser* pUser,
                                           IZoomVideoSDKShareAction* pShareAction,
                                           IZoomVideoSDKRemoteControlRequestHandler* handler) = 0;
virtual void onRemoteControlServiceInstallResult(bool bSuccess) = 0;
```